**I currently estimate tokens by dividing character count by a constant before calling Claude. It's rough. A colleague says the only real number comes back after the request runs. True?**

Your colleague's information is out of date. Anthropic added token counting to the Claude API on November 1, 2024, and its purpose is to determine the total number of tokens in a message before you send that message to Claude. About six weeks later, on December 17, 2024, the Token counting API became available without a beta header. Swap your character-based estimate for a call to the Token counting API, and you'll have a calculated count for the message ahead of the real request.